A podcast transcript summarizer in Rust decides what went wrong with a Claude API call by formatting the error into a string and searching it for words like "rate" or "timeout". A reviewer flags the code and asks for something sturdier.

The Rust SDK (`anthropic` crate, in beta) provides typed errors for this. A failed call returns an `anthropic::CallError`, and its variant tells the category: `CallError::Api` wraps an API error, and `CallError::Timeout` marks a request that timed out. For API errors, `kind()` narrows it further and can be compared with an `ApiErrorKind` value. Branch on the variant and on `kind()`, never on the message text.

```rust
use anthropic::{ApiErrorKind, CallError};

if let Err(CallError::Api(error)) = &result {
    if error.kind() == ApiErrorKind::RateLimit {
        eprintln!("Rate limited: {error}");
    }
}
```

`result` is the value of `client.messages().create(params).await`. Printing the message for a log remains fine.